**Which machine's filesystem does Claude's bash tool touch? If Claude asks for `ls *.py`, whose Python files get listed?**

The files in the environment where your application runs its shell. The bash tool on the Claude API is a client tool, meaning Claude requests commands but doesn't run them. When Claude wants a listing, it returns a `tool_use` block whose input is `{"command": "ls *.py"}`, and nothing executes until your code acts on it.

Your application then runs the command in a bash session that it owns, inside your own environment, and sends the output back in a `tool_result` block. Claude chooses the command, while the shell process that carries it out belongs to you.